Juggling three feature branches, Anders keeps a separate git worktree for each. His repository holds a local plugin catalog for Claude Code, declared with a relative path, and he has begun copying that folder into every worktree so each session can find it.

The copying is unnecessary. When a Claude Code marketplace (a catalog of plugins) uses a local `directory` or `file` source with a relative path, Claude Code resolves the path against the repository's main checkout. Starting Claude Code inside a worktree doesn't change that: the path still points at the main checkout. All three of Anders's worktrees therefore share a single marketplace location. To change the catalog, he edits the copy in the main checkout, since that is the location every worktree's session resolves to.